**Questions and answers: "The block is bound to a different conversation" on the Claude API**

*What is the API objecting to?*
Your request returned a thinking block (reasoning content from an earlier Claude response) that failed the prefix check, which concerns the content that came before the block. The result is a 400 `invalid_request_error`:

```text
messages.{i}.content.{j}: Invalid `signature` in `thinking` block. The block is bound to a different conversation. Remove the block, or set `thinking.block_binding.prefix_mismatch_behavior` to "drop_block".
```

*Which block is at fault?*
The path at the front gives the message index and content index of the first block that failed.

*How do I find the cause?*
Put two requests side by side: the failing one and the one you sent when the model produced that block. Compare `system`, `tools`, and the messages that precede the block.

*Will a retry clear it?*
No. An identical history gets an identical rejection.

*I patched the bug that edited the history. Why does this conversation still fail?*
The patch changes what your code does from now on. It does nothing for a conversation whose history still contains the edit.

*Can I rescue the conversation by removing content?*
Yes. Delete the block that the error points to. Also delete each `thinking` and `redacted_thinking` block that follows it, both in the same message and in all later messages. Retry, and do not put the removed blocks back in subsequent requests.

*How do I avoid this in conversations that haven't started yet?*
Treat history as append-only. Add new messages at the end and leave earlier content as it was sent.